**Annotated event log: a workflow run that pauses at the budget**

The log below is an illustrative sequence from a session in Claude Managed Agents (beta, header `managed-agents-2026-04-01`). Its agent has dynamic workflows turned on, which is the condition for `workflow_run.*` events to appear on the session's stream. Only the event types are shown.

```text
1  workflow_run.created
2  workflow_run.status_running
3  workflow_run.phase_started
4  workflow_run.status_idle
5  workflow_run.status_running
6  workflow_run.phase_ended
7  workflow_run.status_ended
```

**Line 1** announces the new run. Besides `workflow_run_id`, it supplies the run's `name`, its `description` and `phases`, the phases declared for the run. A status event comes afterward, although an interrupt can mean that none does.

**Line 2** is the actual start, and a noticeable gap after line 1 is normal. A run that begins idle might show `workflow_run.status_idle` here instead.

**Line 3** records entry into a phase, identified by `workflow_run_phase_id`.

**Line 4** says that the run was paused, in this case because of the session's budget. Had the pause followed an interrupt, this line might be absent.

**Line 5** repeats the running event, because the server sends it again on resuming from a budget pause. Resuming after an interrupt carries no such guarantee.

**Line 6** records the exit from the phase. It has `workflow_run_id` and `workflow_run_phase_id`, as line 3 does, and adds `phase_started_id`.

**Line 7** closes the run.

Six of the seven workflow event types appear in this log. The missing one is `workflow_run.error`. All seven include the `workflow_run_id` field.